**Deciding which headers a wrapper function should expose**

Oluwaseun maintains his team's thin HTTP wrapper around the Claude API. He is adding a function that checks whether a telemetry destination responds, and he needs to know which Anthropic-specific headers to offer as arguments and whether to make them mandatory.

The function targets the beta Test a Telemetry Destination endpoint, `POST /v1/organizations/telemetry_destinations/{destination_id}/test`. It accepts two optional headers. `anthropic-version` is a string, for example `2026-10-21`. `anthropic-beta` is an array of AnthropicBeta values. As both are optional, he makes them optional arguments. This request sets the first and omits the second:

```bash
curl https://api.anthropic.com/v1/organizations/telemetry_destinations/$DESTINATION_ID/test \
    -X POST \
    -H 'Content-Length: 0' \
    -H 'anthropic-version: 2026-10-21' \
    -H "Authorization: Bearer $ANTHROPIC_API_KEY"
```

These request headers are separate from the destination's own registered headers, which accompany the test span.